**Q: How would I find out that a person at Anthropic had looked at my organization's Claude Platform data?**

Access Transparency is the feature for this. Each time someone at Anthropic views your data, it gives you a record. The records are `anthropic_access` events, and you read them from the Activity Feed of the Compliance API, which must be on for you to read them.

Its coverage has a boundary: Access Transparency does not extend to every piece of data in your organization, so an event appears only for an access that it covers. It also records views by people. The fully automated checks that Anthropic's safety monitoring systems run on prompts and responses create no `anthropic_access` event.